Caching is an entry-level setting and deferral is a member-level setting on the Claude API's two client toolsets, where one `tools` entry declares a fixed set of member tools. A member's value in `configs` accepts only `enabled` and `defer_loading`, so `cache_control` is rejected there. In the other direction, `defer_loading` on the entry produces an `invalid_request_error`, as do enabled members with differing values. A deferring member's value looks like this, repeated for every enabled member, and the entry should then have no `cache_control`:

```json
{ "defer_loading": true }
```

These rules apply to `computer_toolset_20260801` and `browser_toolset_20260801`.